**Q: We set an egress allowlist for Claude Desktop on 3P. Does it carry over to Code sessions, or is it only for the Claude tab?**

It carries over. In Code sessions of Claude Desktop on third-party (3P), the egress allowlist, which is the `allowedEgressHosts` key, is handed to Claude Code as managed settings. Those settings reach two places: Claude Code's own Web Fetch tool, which retrieves the contents of a URL, and its shell sandbox, where shell commands run.

There is one exception. If you deploy Claude Code managed settings separately and those take precedence, the list doesn't reach the tool and the sandbox this way. The two places also treat the list differently: sandboxed shell commands reach only the listed hosts, while Web Fetch isn't blocked from other hosts.